**What a team does once Claude is on call**

Reading the handoff and merging small PRs is where the team's time is described as going, with people keeping the judgment calls. The work arrives at three speeds. Every quarter, and especially after infrastructure changes, replay re-validation is run. Every week brings a handoff with on-call health, a drift check and promotion PRs. Every incident passes through triage → verify → log. Together these are the three post-setup loops of the On-Call Kit, published by Anthropic on GitHub as anthropics/oncall-kit.